A developer debugging an electronics store's assistant wants to know what it reads when it saves facts after a turn. He also asks what happens if a shopper's memory is wiped while that step is still running.

In the reference agents of anthropics/commerce-agents, this step is post-turn extraction. It reads the user and assistant text of the last exchange, through `transcript_text` in `commerce_common/turn.py`. If the subject, the shopper or merchant operation the memory belongs to, was purged in the meantime, `extract_and_store` drops its batch, so those facts are not stored. How extraction runs depends on the path. The Messages API runtimes run it through `update_memory`, and the SDK host calls the runtime. The hosted path writes memory through `save_memory` only, so on that path he should look for `save_memory` calls.